An IT administrator at a publishing house was asked by editors what gets captured when the company's new assistant operates a desktop for them. One editor guessed that it quietly gathers everything on the machine.

The assistant was built with computer use, the beta feature on the Anthropic API that lets Claude read the screen, move the cursor, click and type. It is currently limited to commercial customers and has to be built and enabled by a developer.

The administrator can give a short answer. When a user prompts it, computer use processes and collects screenshots of the computer's display, together with that user's Inputs and Outputs. Anthropic will not collect any additional data from the user's computer interface. Because screenshots come from the display, what is visible on screen during a task is what the editors should keep in mind.